**Top-level `name` in a Claude Code `marketplace.json`**

The top-level `name` string in `marketplace.json`, the file that defines a Claude Code plugin marketplace, is the marketplace's identifier. It may use letters, digits, `.`, `_`, and `-`. It must begin with a letter or digit, can't contain `..`, and can't be one of the reserved marketplace names. `claude plugin validate` fails any name that breaks the character rules, since Claude Code can't install plugins from a marketplace named that way. When installing, users type this value after the `@` in a plugin id.

```json
"name": "my-marketplace"
```

With that value, a plugin id reads `my-plugin@my-marketplace`.